Salesforce in Claude is a plugin that Anthropic released in beta and built with Salesforce. It brings a seller's accounts, opportunities, and pipeline into Claude, and it does so under the Salesforce permissions that the seller already has. Anthropic presented it as a way for sellers to research companies, prepare for calls, review pipeline, and draft CRM updates from within Claude.